**`data_residency` and `inference_data_privacy` in an Update Workspace response**

`data_residency` and `inference_data_privacy` are nested objects in the example response of the Claude API's beta Update Workspace endpoint (`POST /v1/organizations/workspaces/{workspace_id}`). The first holds `allowed_inference_geos`, `default_inference_geo` and `workspace_geo`. The second holds `human_review`, `safeguards_storage` and `transcripts_storage`, and each of those three is an object with a `type` field. Setting `inference_data_privacy` in a request requires the `anthropic-beta` value `efs-2026-10-01`.

```json
{
  "data_residency": {
    "allowed_inference_geos": "unrestricted",
    "default_inference_geo": "global",
    "workspace_geo": "us"
  },
  "inference_data_privacy": {
    "human_review": {"type": "disabled"},
    "safeguards_storage": {"type": "internal"},
    "transcripts_storage": {"type": "internal"}
  }
}
```